Step 4 of the clinical-trial-protocol skill, titled "Clinical Protocol Operations and Statistics", is defined in `references/04-protocol-operations.md` in Anthropic's anthropics/healthcare GitHub repository. It is the subskill that writes Sections 8-11 of a clinical study protocol, which cover operations, assessments and statistics. Its content includes efficacy and safety assessments, adverse event reporting, a statistical analysis plan with a sample size calculation, regulatory and operational considerations, and references. The skill's README describes generated protocols as preliminary and says they do not constitute FDA or IRB approval.